An unchanged prompt may use more tokens on Claude Fable 5.2 than it did on Claude Opus 4.6 or an earlier Claude Opus model. Images also come with higher resolution and a higher token cost, which has to be budgeted for, and logic that rescales coordinates needs updating. For text, the migration step is to count each prompt again and then review the Messages API settings sized from the old numbers: compaction triggers and `max_tokens`.